**My Stop hook in Claude Code never fires when a turn dies on an API error. Is that a bug?**

No, that is expected. When a Claude Code turn ends because of an API error, the `StopFailure` hook event runs in place of `Stop`. Register your handler under `StopFailure` if you want to record the failure in a log, send an alert, or kick off a recovery action.

Be aware that `StopFailure` has no decision control. A `Stop` hook can return `"decision": "block"` to keep Claude working, but a `StopFailure` hook cannot. Claude Code disregards both what the hook outputs and the exit code it returns. The single exception is `terminalSequence`, which is not ignored.